The Managed Agents service, operated by Anthropic, receives the conversation history and tool results in Claude Managed Agents (beta) under both environment options, cloud and self-hosted sandbox. This is the route by which the model gets the result of every tool call. Picking one option over the other alters neither the product's compliance coverage nor the length of time it keeps conversation history.